**`structuredContent` in an MCP tool result**

`structuredContent` is the field of a Model Context Protocol (MCP) `tools/call` result that conforms to the tool's `outputSchema`, the JSON Schema describing the tool's output. For backwards compatibility, the result also includes the serialized JSON as a text item in `content`. This excerpt from a version 2026-07-28 result of a `searchFlights` call shows both:

```json
"content": [
  {
    "type": "text",
    "text": "{\"flights\":[{\"flightNumber\":\"EX101\",\"priceUsd\":640}]}"
  }
],
"structuredContent": {
  "flights": [{ "flightNumber": "EX101", "priceUsd": 640 }]
}
```